**My Managed Agents agent has no reason to browse. How do I switch off web search and page fetching in Java without dropping the whole built-in toolset?**

Keep the toolset and add a config entry for each web tool. In the Anthropic Java SDK, the Claude Managed Agents built-in toolset is `BetaManagedAgentsAgentToolset20260401Params`, and its builder takes per-tool settings through `.addConfig(...)`. The `web_fetch` and `web_search` tools each have their own config class, so turning both off takes two calls:

```java
.addTool(BetaManagedAgentsAgentToolset20260401Params.builder()
    .addConfig(BetaManagedAgentsWebFetchToolConfigParams.builder().enabled(false).build())
    .addConfig(BetaManagedAgentsWebSearchToolConfigParams.builder().enabled(false).build())
    .build())
```

Place this on the `AgentCreateParams.builder()` chain passed to the beta method `client.beta().agents().create(...)`. Set `enabled` to true on either tool only when the job as described needs the web.